# Worked example: three adjustments to an employment-legal configuration

Suppose an in-house employment lawyer has finished setting up the employment-legal plugin from Anthropic's claude-for-legal GitHub repository. The setup skill, `cold-start-interview`, directs Claude to close by saying that every answer can be changed and by naming the three settings that, according to the skill, people adjust most. This hypothetical lawyer ends up touching all three.

**1. The jurisdiction list.** This setting changes as a company's footprint, meaning the states and countries where it has employees, grows. The company hires in a new state. Repeating the whole setup interview is unnecessary, because the `--redo` flag accepts a section and re-interviews only that part:

```
/employment-legal:cold-start-interview --redo <section>
```

**2. The high-risk termination flags.** These get revised as users calibrate, in the skill's words, "what's actually scary vs. what's noise". After several termination reviews, the lawyer decides that one flag is noise. Claude's closing message had given the location of the configuration and described it as a plain text file that can be read and edited directly, so the lawyer opens it and edits the entry:

```
~/.claude/plugins/config/claude-for-legal/employment-legal/CLAUDE.md
```

**3. The escalation matrix.** Shifting reporting lines are the reason the skill gives for changing this one. Following a reorganization, the lawyer wants matters escalated at a different point and uses ordinary language, on the pattern "change my escalation threshold to Y". The skill's closing note says that the relevant skill will write such a change. The same route covers preferences, on the pattern "update my playbook to prefer X".